Some Claude models are priced differently depending on how long the prompt is. If an effective rate for one of them was calculated from the Usage and Cost Analytics API, by dividing cost amounts by matching token counts, it should not be used unchecked. Compare it first with Anthropic's Pricing page, which describes this prompt-length dependence as long context pricing.